**I see `environment_archived_error` in my deployment's history. What is that telling me, and what else might show up there?**

That value is the `error.type` of a failed deployment run, the record that Claude Managed Agents (beta) writes for each attempt by a scheduled deployment to start a session. The type explains why session creation was rejected. Here, the environment was archived. The relevant fields of such a run look like this:

```json
{
  "session_id": null,
  "error": {
    "type": "environment_archived_error",
    "message": "environment `env_01abc` is archived"
  }
}
```

`session_id` is `null` because no session was created, and `error.message` names the archived environment. Other values of `error.type` include `agent_archived_error` and `session_rate_limited_error`. These three are examples, so write your handling to accept other types too.